"Can we have it by Friday?" asks the product lead at an agricultural equipment manufacturer. Its internal parts-lookup assistant runs on Claude Platform on AWS, and leadership wants Anthropic's enterprise safeguards program turned on before a rollout to field technicians.

Friday is unlikely, because Enterprise Frontier Safeguards (EFS), currently in beta, requires approval and review can take several weeks. On Claude Platform, Claude Platform on AWS, and Claude Models on Google Cloud (Anthropic managed), a company gets approved by applying in the Verification Portal, Anthropic's site for applying to programs. The program is meant for established organizations that Anthropic can verify from public records. The developer should submit the application in the Verification Portal early and set the rollout date with a review of several weeks in mind.